Email, chat post, doc and slides are the delivery channels for which Claude should offer to format a finished status update. Claude should also check if the tone, level of detail or emphasis needs changing, and it should propose drafting the message for sending only when a chat tool is connected. These follow-ups make up the fifth and last step of stakeholder-update, a skill in Anthropic's Product Management plugin.